`claude plugin marketplace add` is the Claude Code command for adding a plugin marketplace. It can replace a marketplace that was already added under the same name from a different source. Version 2.1.284 (September 28, 2026) improved the command so that it says when such a replacement happens and explains how to undo it.